**Q: Python's client for Claude in Amazon Bedrock is `AnthropicBedrockMantle`, so it's the same name in C# and Go, I assume?**

The names differ in both languages. C# uses `AnthropicBedrockMantleClient` from `Anthropic.Bedrock`, takes the region as `AwsRegion`, and sends requests with `client.Messages.Create(...)`. Go uses the function `bedrock.NewMantleClient`, which takes a context and a `bedrock.MantleClientConfig` with `AWSRegion` and also returns an error. Requests go through `client.Messages.New(...)`. Both clients call the `bedrock-mantle` endpoint.

```csharp
using Anthropic.Bedrock;
using Anthropic.Models.Messages;

var client = new AnthropicBedrockMantleClient(new() { AwsRegion = "us-east-1" });

var message = await client.Messages.Create(new()
{
    Model = "anthropic.claude-opus-5-5",
    MaxTokens = 1024,
    Messages = [new UserMessageParam { Content = "Hello, Claude" }],
});
```

```go
client, err := bedrock.NewMantleClient(
	context.Background(),
	bedrock.MantleClientConfig{AWSRegion: "us-east-1"},
)
if err != nil {
	panic(err)
}

message, err := client.Messages.New(context.Background(), anthropic.MessageNewParams{
	Model:     "anthropic.claude-opus-5-5",
	MaxTokens: 1024,
	Messages: []anthropic.MessageParam{
		anthropic.NewUserMessage(anthropic.NewTextBlock("Hello, Claude")),
	},
})
```